A pet-care chat service has two code paths: a background worker that condenses conversations and a web handler that sends owners' questions. After the worker ran, the handler began failing with a validation error saying that `compaction` is not one of the expected content block types. Nothing in the message suggests a cause.

The handler is missing a beta header. On-demand compaction on the Claude API needs `compact-2026-09-04` on the request for the summary and on every later request carrying the signed `compaction` block. In the Python SDK:

```python
response = client.beta.messages.create(
    model="claude-opus-5-6",
    max_tokens=8192,
    betas=["compact-2026-09-04"],
    messages=history,
)
```

The two omissions look different. On the compaction request, the 400 says that the `compaction` parameter `requires anthropic-beta: compact-2026-09-04`. On a later request with the block, the 400 is the content block validation error, which never mentions the header.